**When to declare the tool that carries Claude's reports**

From the very first request of a conversation, an async tools application on the Claude Messages API should already list any tool that Claude will use to message the user. The same timing holds for the wait tool, and both go in `tools`. Declaring it is half the setup. Claude also needs a system prompt instruction with two parts: send a report through the tool when a `wait` call will follow, and use plain text replies at times when nothing is still running. `send_to_user` is a sample of such a tool.